**"One logical change per PR"**

"One logical change per PR" is a pull request rule in the CLAUDE.md of the anthropic-sdk-python repository, which contains the Anthropic SDK for Python. It limits each pull request (PR) to a single logical change. The guide lists three kinds of material that go elsewhere: unrelated fixes, formatting, and incidental changes to `uv.lock`.